**Which model do an organization's new conversations start with?**

The organization-wide answer, covering both the model and its effort level, is available from the Compliance API at GET `/v1/compliance/organizations/{organization_id}/settings` under the name `default_model`. Some members start elsewhere: those in a custom role that has its own default get that one instead, and efficient mode or the model router takes its place in unified Chat and Cowork. Expect the setting to be missing in two cases, namely when the organization lacks one single default and when its default model is not publicly available.